A project manager at an architecture studio wants her new hospital-renovation project in Claude labeled with its cost code. She can edit the project, but she isn't an administrator, and she wonders whether she has to file a request every time.

With project tags in Claude Enterprise (in beta as of November 6, 2026), the work is split between two roles. An Owner creates the tag itself in Organization settings, for example one named `cost_code`. After that, anyone who can edit a project sets the tag's value for that project. She needs the Owner only if the tag doesn't exist yet. Once it does, her edit access is enough to enter her project's code, and that project's spend then groups under the code in Usage > Spend by project.